**Two moments to hand Claude a retrieved passage**

An FAQ bot may have the relevant article in hand when the customer's question arrives, in which case the article can travel directly in the user message. A research assistant may instead fetch text by running a tool, and then the text belongs inside the tool result, meaning the tool output returned to Claude. The Claude API covers both cases with a single block type for developer-retrieved text, and it accepts that type in either place: `search_result`.